"If I connect this to our client records, does it just start changing them?" A veteran advisor asks this after a colleague suggests using Claude for the paperwork that follows client meetings. She likes the idea of less typing but wants the final say on what goes into a client's file.

With the Claude for Financial Advisors plugin, approval sits with the advisor. Claude prepares briefs and drafts, and it stages actions such as CRM updates for the advisor to approve. Staging means that the action is set up and waits for her decision. After a meeting, for example, Claude could draft the follow-up and stage an update to the CRM, the system that holds her client records, and she would then look at that staged update and decide whether to approve it.